The `not_found_error` (404) that a Claude Mythos model returns through the Claude API does not identify its own cause. One possibility is that the model requires 30-day data retention, which is not enabled, and the organization's legacy zero data retention (Legacy ZDR) arrangement does not cover the model. The other is that the caller has no access to the model. Because either explanation fits, the first step is asking the account team to confirm access, and turning on retention comes only afterward.